A test that flips an organization setting and immediately asserts on the new value can fail without anything being wrong with the change. Edits made within the past few minutes might not be visible yet, even though each control is evaluated at the moment of the request. Leaving some time between the edit and the check allows for this lag in the Compliance API's Security posture endpoint.